**Q: What's the syntax for listing models in the Claude Office add-in manifest? I'd like to control the name shown in the picker for one of them.**

The `available_models` key, which overrides the add-in's model picker, takes two formats. The simpler is a comma-separated list of ids:

```bash
available_models='claude-opus-4-8,claude-sonnet-5'
```

When picker labels matter, as in your case, use a JSON array whose items are ids, `{id, label}` objects, or a mix of both:

```bash
available_models='[{"id":"claude-opus-4-8","label":"Opus 4.8"},"claude-sonnet-5"]'
```

In the second example, `claude-opus-4-8` is given the label "Opus 4.8", while `claude-sonnet-5` is listed as a plain id. Either way, users see only the models listed.